Open-source scanners for container images and dependency manifests appear as a practical tip in Anthropic's post "Preparing your security program for AI-accelerated offense." Anthropic notes that several of them run as a single continuous integration step. They annotate Common Vulnerability and Exposure (CVE) entries with data from the CISA Known Exploited Vulnerabilities (KEV) catalog and the Exploit Prediction Scoring System (EPSS), so prioritization is built in.